Priya leads a small team building a research assistant. It must pull from a wiki, a ticket tracker and a code repository, and her first prototype is one tangled module where every integration touches everything else. She wants a layout in which each data source stays in its own box.

The Model Context Protocol (MCP) offers that layout. As of specification version `2026-07-28`, MCP uses a client-host-server architecture. Priya's application is the host, and a single host can run multiple client instances that talk to servers supplying context. The protocol is built on JSON-RPC and concentrates on exchanging context between clients and servers. She would place the wiki, the tracker and the repository behind separate servers and let her host run the clients that reach them. The result integrates AI capabilities across applications while keeping security boundaries clear and concerns isolated.